The prompt × effort interaction is the way a prompt's quality depends on the effort level it runs at. In the cost-reduction search for a Claude-powered app, this interaction is unmeasured. The winning prompt was selected at an earlier effort point, so a prompt tuned under rich thinking may not hold at lower effort. The insurance is the joint confirm, a final run that tests model, prompt and effort as one configuration.